**Still on Claude Opus 4.7, and the tool overhead looks heavy. Would another model trim it?**

Several would. With at least one tool in the request, the Claude API adds a system prompt that enables tool use, and its size varies by model and `tool_choice`:

| Model | `auto` or `none` | `any` or `tool` |
| --- | --- | --- |
| Claude Opus 4.7 | 675 tokens | 804 tokens |
| Claude Sonnet 5 | 354 tokens | 474 tokens |
| Claude Opus 4.8 | 290 tokens | 410 tokens |
| Claude Opus 5 | 286 tokens | 406 tokens |
| Claude Haiku 5.5 | 286 tokens | 406 tokens |

Moving from Claude Opus 4.7 to Claude Opus 5 with `auto` saves 389 tokens per request. Tool definitions and `tool_use` or `tool_result` blocks are counted separately.